**Putting an image's `file_id` in a `document` block**

An application that wraps every upload in a `document` block will fail on the Claude API as soon as a user supplies a picture. The Messages request is rejected with status 400, because an image file doesn't match that content block type; an `image` block is the one that fits. Choose the block according to the file behind each `file_id`. The Files API calls this failure the invalid file type error.